A property-listing platform gives each agency a role confined to one workspace, and its developer assumes such a role cannot touch encryption or telemetry at all. That is only partly true on Claude Platform on AWS. With `aws-external-anthropic:*` allowed on a single workspace ARN, the encryption key actions and the account-scoped telemetry destination actions are filtered out, but two abilities remain.

First, the role can attach an encryption key that is already registered to its own workspace, using the IAM action `UpdateWorkspace`. Second, if the role is given a telemetry destination's ID, it can add its own workspace to that destination or remove the workspace from it. The developer can register a key elsewhere, for example in the Claude Console, and let the agency's role attach it.